**A teammate cleaned up IAM, changed some grants and deleted a custom role on our EFS Cloud Storage setup. Will re-running apply fix it all?**

Only part of it. For a customer-owned Cloud Storage bucket in Enterprise Frontier Safeguards (EFS, in beta), changed grants or settings are repaired by applying the setup file again with the same values. Check that the plan destroys nothing.

The deleted custom role needs a separate fix, because an apply doesn't restore it. Run `gcloud iam roles undelete` within 7 days. Act sooner than that deadline suggests: you can lose data from failed writes if the bucket isn't restored within about 46 hours of the request.